**Q: I review a lot of models. What structure does the dcf-model skill in Anthropic's financial-services repo require before a workbook is handed over?**

The skill makes a structure check mandatory before Claude delivers a discounted cash flow (DCF) model. The workbook needs:

- scenario blocks for Bear, Base and Bull cases, with assumptions across the projection years;
- a working case selector (the cell set to 1, 2 or 3) whose formulas reference the correct scenario blocks;
- two sheets: DCF and WACC (weighted average cost of capital);
- sensitivity tables at the bottom of the DCF sheet, not on a separate sheet, fully populated with formulas;
- cell comments on all hardcoded inputs;
- professional borders around major sections.